Before assigning a company analysis project, a business school lecturer named Daniel wants to know whether one Claude add-on could cover the research his students need: finding companies, reading their filings, and comparing business lines and valuation figures.

He checks what the Fiscal.ai plugin for Claude includes. Under "What's included," its marketplace listing names a component called `fiscal`, which uses the production Fiscal.ai MCP for source-linked public-company data and research. The areas listed for `fiscal` include:

- company discovery
- filings
- financial statements
- segments and KPIs (key performance indicators)
- prices
- capitalization
- ratios

Daniel maps these to his assignment. Company discovery corresponds to picking firms, segments and KPIs correspond to the business-line comparison, and prices, capitalization and ratios correspond to the valuation part. Because the coverage is described as public-company data, he limits the project to publicly traded firms.